Calling `client.beta.sessions.events.send` in the Python SDK takes two things: the ID of a Claude Managed Agents session and an `events` list. With a `system.message` event in that list, the call passes the agent a runtime detail as system context, here the user's timezone:

```python
client.beta.sessions.events.send(
    session.id,
    events=[
        {
            "type": "system.message",
            "content": [
                {"type": "text", "text": "The user's current timezone is America/New_York."},
            ],
        },
    ],
)
```

The method sits in the SDK's beta namespace. The agent's primary model has to support `system.message`; Claude Haiku 5.5 does, and Claude Sonnet 5 does not.